Direct peer-to-peer streaming with HD video support, in the words of the Zoom plugin's video-sdk/web skill, is chosen at the initialization step of a Zoom Video SDK for Web app. After creating the client, the app calls `init` with `'en-US'`, `'Global'` and an options object holding `patchJsMedia: true` and `webrtc: true`. The `webrtc` flag turns on what the skill calls WebRTC mode.

```javascript
const client = ZoomVideo.createClient();
await client.init('en-US', 'Global', { patchJsMedia: true, webrtc: true });
```